**Reaching an MCP server without managing the connection**

When an application needs the functionality of a Model Context Protocol (MCP) server, something has to carry messages between the two. Developers usually want their application logic kept free of connection details, so that it can use the server through plain method calls. The piece that fills this bridging role is called the MCP client. In an application built on the Claude API, it is what makes the server's capabilities reachable from the rest of the code.